Message threads is a feature of Anthropic's Messages API that was announced on November 2, 2026. On that date Anthropic said it was available in public beta on the Claude Platform. The announcement, titled "Make long-running agents faster with message threads," presented it as new in the Messages API: a developer sends the conversation once, and on every later turn the API receives only what is new.